**Three moves to make a text searchable by exact terms**

Making a document searchable by exact terms takes three moves: split it into sections, load those sections into a store, and run a query. In Python, Claude Academy's "Building with the Claude API" course writes them like this:

```python
# 1. Chunk your text by sections
chunks = chunk_by_section(text)

# 2. Create a BM25 store and add documents
store = BM25Index()
for chunk in chunks:
    store.add_document({"content": chunk})

# 3. Search the store
results = store.search("What happened with INC-2023-Q4-011?", 3)
```

The result is a basic BM25 (Best Match 25) search system, built around `BM25Index`.